Running out of context window during generation is an outcome that applications must handle after they switch from Claude Opus 4.1 to Claude Opus 5.6. The newer model takes the request as long as the input fits, so the limit is reported on a returned response. A response that fills the window ends with the stop reason `model_context_window_exceeded`. In the Python SDK, read it from the object that `client.messages.create` returns:

```python
response = client.messages.create(...)

if response.stop_reason == "model_context_window_exceeded":
    pass  # the response filled the context window
```